**Getting a fresh checkpoint for each transparency log verification run**

A job that verifies recent Access Transparency events needs the latest signed checkpoint, the note that states the tree size and root hash of the organization's transparency log (beta). Reusing a cached one conceals the present size of the log, so events served since then appear not to be covered. The job therefore asks the Compliance API again instead of caching, sending its Compliance Access Key in `x-api-key` to `GET /v1/compliance/transparency_log/checkpoint`:

```bash
curl --fail-with-body -sS \
  "https://api.anthropic.com/v1/compliance/transparency_log/checkpoint" \
  -H "x-api-key: $ANTHROPIC_COMPLIANCE_ACCESS_KEY" \
  -H "anthropic-version: 2026-10-21"
```